**Q: Is the point of slicing microphone audio into small uploads for Zoom Scribe partly to dodge timeouts on the frontend? That's my guess from seeing 504s on long requests.**

Your guess matches one of the two reasons given by the Scribe skill in the partner-built Zoom plugin (`anthropics/knowledge-work-plugins`). The skill says chunked pseudo-streaming, which means sending repeated short file uploads instead of one long stream, lowers the chance of a frontend `504` on longer synchronous requests. Its claim is a lower chance, not the removal of the error. The second reason concerns the user's view: transcript updates arrive incrementally, without waiting for one long request. The skill still treats the pattern as suitable only for a lightweight browser demo or a rough incremental transcript.